**Q: Who decides how long Claude Opus 5.6 reasons before answering, me or the model?**

A: Both play a part. Claude Opus 5.6 uses adaptive thinking, meaning the model itself decides how much to think, and this mode is always on. Your control is the effort parameter, which steers how deep that thinking goes. On the Claude API, effort defaults to `medium` for Claude Opus 5.6.

If you remember handing Claude a fixed number of thinking tokens, that was extended thinking, the manual `budget_tokens` mode found on earlier Claude models. With Claude Opus 5.6, adjust effort when you want deeper or lighter thinking.